**Q: My Cowork plugin works and I'm down to the README. What's supposed to be in it?**

The create-cowork-plugin skill in Anthropic's knowledge-work-plugins repository says every plugin should include a README.md with five parts. Overview states what the plugin does. Components lists its skills, agents, hooks and MCP servers. Setup covers any required environment variables or configuration. Usage explains how to trigger each skill. Customization mentions CONNECTORS.md if that file exists; CONNECTORS.md is the file created at the plugin root when a plugin references external tools by category rather than by specific product.